# Claude Cowork: Questions from a New User

**What do I get back from Claude Cowork?**
You get finished work. Cowork accepts a whole task that spans your files and connected tools. It reads from your folders and from the services you connect, works through the task over many steps, and saves the result where you can open it.

**Which task should I try first?**
Take something real from your to-do list. Look for a task that is scattered across several of your tools, one that needs multiple steps, or one that requires real work on your computer. If the task involves files on your computer, use the Claude desktop app.

**What do I have to provide?**
Set the working folder, which is the place Cowork reads context from and saves results to, and describe the result you need.

**Can Cowork keep context from one session to the next?**
Use a Project as the working location. A Project retains its own files, instructions, and memory across sessions. To create one, go to **Projects** in the sidebar.

**Are there ready-made commands?**
Cowork's guided setup installs a plugin, which is a package of skills, connectors, and slash commands for your role. Typing `/` lists the slash commands that the plugin installed.